**Q: New here. Claude Fable 5.2 is supposed to reason before it answers, but I never enabled anything. Did I skip a step? And how would I make it think harder or less hard?**

You didn't skip a step. Claude Fable 5.2 uses adaptive thinking, its mode of reasoning before responding, and that mode is always on. The same holds for Claude Mythos 5.2. You don't need to enable it, and on these two models you can't turn it off.

What you can adjust is depth. The effort parameter controls how deeply Claude Fable 5.2 and Claude Mythos 5.2 think, so change effort when you want more or less reasoning on a request.